Reading a child organization's plugin marketplaces from a parent-level key is possible in the Claude Enterprise Plugins API when the key has the `read:org_audit` or `read:compliance_org_data` scope and was created for all of the parent's linked organizations. The child is identified either by UUID or by an ID starting with `org_`. A value in neither form yields a 400, while an organization outside the parent's children, or one lacking Plugins API availability, yields a 404. The identifier goes in the `organization_id` query parameter of `GET /v1/organizations/plugin_marketplaces`.